`inferenceVertexOAuthClientId` is a string key in the Vertex group of Claude Desktop on 3P's managed configuration, shown in the app as "Google OAuth client ID" and supported since version 1.2581.0. Its value is a Desktop-app OAuth client ID, and setting it enables Sign in with Google instead of a credentials file. The key is consent-required: a value delivered by a bootstrap server applies only after the user approves it, unless machine-scoped device management set that server's address or `trustBootstrapDelivery` overrides the default.